Priya runs IT for a logistics company. She wants her developers' laptops to follow the Enterprise Admin Console while keeping the managed settings already deployed to them. She locked the laptops to her organization with `forceLoginOrgUUID`, and now three developers who need an Anthropic API key report that Claude Code won't start.

This is expected. On a computer that sets `forceLoginOrgUUID`, Claude Code doesn't start a session that has `ANTHROPIC_API_KEY`, `ANTHROPIC_AUTH_TOKEN`, or `apiKeyHelper`. For computers where developers need one of these, Priya names her organization in `allowedAdminConsoleOrgUUIDs` instead:

```json
{
  "allowedAdminConsoleOrgUUIDs": ["xxxxxxxx-xxxx-xxxx-xxxx-xxxxxxxxxxxx"]
}
```

The setting requires Claude Code 2.1.336 or later. She also removes `forceLoginOrgUUID` and `forceLoginMethod` from those computers' managed settings. The first makes Claude Code ignore the list, and the second blocks sessions that have an Anthropic API key.